**Q: Got an .mcpb file. It isn't in Claude Desktop's directory. How do I load it?**

That file is a custom desktop extension, a packaged local MCP (Model Context Protocol) server, and Claude Desktop installs it from a different place than directory extensions. Follow these steps:

1. Go to Settings > Extensions in Claude Desktop.
2. Click "Advanced settings".
3. Look for the Extension Developer section.
4. Click "Install Extension…".
5. Choose your .mcpb file and work through the prompts.

The "Browse extensions" button on the Extensions page is for the directory of Anthropic-reviewed tools, so for a file you already have, the Extension Developer section is the route to take.